In claude.ai, the Analytics dashboard lets an organization track how its members use Claude Code under a subscription. It is available on the Team and Enterprise plans. The dashboard serves as an alternative to the Claude Code Analytics API for usage that the API leaves out, namely activity from developers signed in with a Claude subscription plan, which is attributed to the claude.ai organization. It is distinct from the Claude Code Analytics dashboard found in the Claude Console.